**Q: I assumed Claude quietly looks things up online whenever it gets a question about today's news. My app sends plain prompts with no tools set up. Is it checking current events?**

No, it is not. By default, Claude without tools knows only the information in its training data. It cannot access current events, real-time data, or external systems, so a plain prompt about today's news gets answered from what Claude learned in training. If your app needs fresh information, add tool use, the mechanism in which Claude requests outside data and your application fetches it and sends it back.